RAG (retrieval-augmented generation) chunks can be passed to the Claude API's citations feature in two ways, and the choice sets what Claude can cite. Put each RAG chunk into a plain text document if Claude should be able to cite specific sentences, because plain text is chunked into sentences automatically. Put the chunks into one or more custom content documents if you want no further chunking or want to customize any additional chunking yourself.